**Empty `thinking` blocks in an agent's response**

Blank `thinking` blocks in a Claude Opus 5.6 response can be progress updates. When an update runs past a sentence or two, the Claude API delivers it in a progress-update `thinking` block, and the default leaves such blocks without content. To get a summary of each update in those blocks while the reasoning itself stays hidden, opt in to the `thinking-display-updates-2026-08-18` beta and send the `updates` display setting:

```text
thinking: {"type": "adaptive", "display": "updates"}
```